"Mastering Async Agents: Production Insights from Cognition Labs" is an on-demand webinar from Cognition and Anthropic that includes practical implementation guidance for async agents, which are agents that work independently on complex tasks. The guidance takes the form of real demos showing task definition, collaboration patterns and monitoring. The webinar also covers usage patterns and best practices, presented as lessons learned from production deployments.